The "List a plugin's installation settings" operation, `GET /v1/organizations/plugins/{plugin_id}/installation_settings`, needs the `read:plugins` scope in the Claude Enterprise Plugins API. For an organization-owned plugin it returns each group's setting and the plugin's own organization-wide setting, ordered by `created_at` descending. The organization-wide entry is missing while the plugin inherits its marketplace's default. `target_type` filters by `organization` or `rbac_group`. The Python SDK fetches more pages as the loop advances.

```python
import anthropic

client = anthropic.Anthropic()

settings = client.organization.plugins.installation_settings.list(
    "plugin_01Hq3vX8kZcN2mB7pR4tY9wL"
)
for setting in settings:
    print(f"{setting.plugin_id}: {setting.installation_preference}")
```